A program officer has hinted to a literacy charity that its grant may be phased out rather than ended outright. The charity's finance manager already has Claude's side-by-side chart, but its worst case shows all the money vanishing in a single year.

In the same Claude chat, he can ask for that one scenario to be redrawn across time. With Scenario A as the grant-lost case, he writes:

```
What if the grant doesn't drop all at once? Say we lose half in year one and the rest in year two. Redraw Scenario A across two years and tell me if that changes the read.
```

The second year is worth adding because a taper, meaning a loss spread over time, looks different from a one-time cut and can change the read on what is survivable.